Priya is drafting a new question for her team's copy of Anthropic's Claude for Financial Advisors plugin. Her first attempt begins by explaining that an automated skill will parse the reply, and it closes by requesting any disclaimers. Both parts break the rules in `ask-caisey.md`, the file that governs questions to CAISey, CAIS's assistant. It tells Claude to ask plainly and politely, as an advisor would, and never to mention the plugin, a skill, a schema, Claude, or how the answer will be read. A separate rule says, "Never ask for terms, disclaimers or disclosures." The file also notes that each question appears in the signed-in advisor's own CAISey history with nothing marking it as sent by Claude. Priya removes both sentences and keeps the plain request.